`allowed_callers` is the field on a Claude API tool definition that lists who may call the tool: `"direct"` for Claude itself, or a code execution version such as `code_execution_20260120` for programmatic tool calling, where Claude's code makes the call. The code execution value is refused for a custom tool whose `input_schema` contains a recursive `$ref`, meaning a reference cycle such as a schema that points to itself. That request fails with a `400 invalid_request_error` whose message contains `Circular $ref detected`. Direct tool calling accepts the identical schema.